Who the client and counterparty are, what type of matter it is, the key facts, any overrides, related matters and notes on confidentiality: the commercial-legal plugin in anthropics/claude-for-legal keeps all of this in one file per matter. The headings are Parties, Matter type, Key facts, Matter-specific overrides, Related matters and Notes on confidentiality. Above them sit the slug (the matter's short name), the opened date in YYYY-MM-DD form, the status, and a confidentiality level of standard, heightened or clean-team. The matter-workspace skill writes this file from its `matter.md` template.